**Worked example: from sequence hits to annotated flags**

Suppose a binder designed with Anthropic's Binder Gauntlet skill contains two N-G motifs, one D-T motif and several lysines. The skill's developability reference handles them as follows.

*Sequence table.* The script `scripts/sequence_profile.py` reports the sequence-only items together in one table: motif counts and positions, pI and net charge, hydrophobic and charged windows, candidate protease sites, A280 and cysteines. Exposure and interface membership are structure-based and are worked out separately.

*Ranking the motifs.* N-G is the top deamidation motif in a list that also has N-S, N-T, N-N and N-H, ordered NG ≫ NS > NT/NN. D-T is one of four Asp isomerisation (iso-Asp) motifs, with D-G (highest), D-S and D-D. The bundled script counts only the two commonest, D-G and D-S, so its count leaves out this design's D-T.

*Adding structure.* For each hit Claude records position, relative SASA (solvent-accessible surface area, from freesasa on the monomer model), DSSP secondary structure, and whether any heavy atom lies within 4–5 Å of the target in the complex model. Suppose the first N-G sits in a buried helix core and the second in an exposed interface loop. These are different risks, since flexible, exposed loops deamidate fastest, and Claude says which is which. The D-T is read with the same exposure logic.

*The lysines.* A K or R not before P is a canonical trypsin site. The other rules are chymotrypsin (F/W/Y/L), Asp-N (before D) and Glu-C (after E). Only sites in DSSP loop/coil with relative SASA above 30% are counted, so a lysine in a helix drops out. Hyperstable helical bundles resist proteolysis in practice, so the count goes to the lab as a flag list for its protease/serum assay and is not a prediction.